Zoom Revenue Accelerator's Deals endpoints have four granular OAuth scopes in the Zoom plugin's granular-scopes reference (Anthropic's knowledge-work-plugins repository). List deals takes `zra:read:list_deals`, Get deal information takes `zra:read:deal`, Get deal activities takes `zra:read:list_deal_activities`, and Delete activity from the deal takes `zra:delete:deal_activity`. Each scope is also listed with an `:admin` suffix, such as `zra:read:deal:admin`. All four endpoints appear a second time marked [Deprecated], and those deprecated versions keep the same scopes.